**What does Anthropic do with my data if I use the Small Business plugin? Is there one policy for everyone?**

There isn't a single policy. How Anthropic uses your data depends on your Claude plan, and that applies when you use the Claude for Small Business plugin too. One policy covers individual plans, and a separate one covers Team and Enterprise plans. Find out which kind of plan you're on, then read the policy written for it.